Before approving a new tool for his team, an engineering manager at an insurance company wants to know which named components come with it, so that he can tell each group which part relates to their work.

The Claude marketplace listing for the DataRobot Agent Skills plugin answers this under "What's included", where it shows six skills:

- `datarobot-agent-assist`
- `datarobot-agent-assist-build`
- `datarobot-agent-assist-simulate`
- `datarobot-agent-llm-selection`
- `datarobot-app-framework-cicd`
- `datarobot-data-preparation`

The first four concern AI agents on DataRobot: designing, building and deploying them, testing them adversarially before deployment, and configuring their language model integration. The fifth gives guidance on CI/CD pipelines for DataRobot application templates. The sixth handles uploading, managing and validating data. He can point his agent developers to the first four, his platform staff to the fifth, and his analysts to the last.